**Q: If I give a colleague view access to a shared Claude project, can they only read it? What are the access levels?**

View access includes chatting too. A shared Claude project, available on Team and Enterprise plans, has three permission levels:

- **Can view:** Members see project contents, access the knowledge and chat, but they can't make changes.
- **Can edit:** Members can modify instructions, update knowledge, manage other members and actively contribute.
- **Owner:** The project's creator controls everything, including who sees the project. The Owner can share it with specific people or make it visible to the entire organization.

Note that Can edit includes managing other members, so choose Can view for someone who only needs to use the project as it stands.